**Q: Reviewing a teammate's request that connects an Amazon Bedrock project to an EFS user profile. What should I verify, and what is `workspace_arn` supposed to hold?**

Despite its name, `workspace_arn` holds the Bedrock project's ARN, exactly as AWS returned it. For Enterprise Frontier Safeguards (EFS), check these points:

- **Endpoint:** `POST /v1/user_profiles/{profile_id}/providers/aws/bedrock_workspaces`, with the end customer's profile ID in the path
- **Beta header:** `anthropic-beta: user-profiles-bedrock-workspaces-2026-10-21`
- **Body:** `workspace_arn` and `application_token`, the token issued for that project
- **Credential:** one that belongs to an Organization Admin

When the link succeeds, the response has an ID beginning with `bewo_`.